**`/checkpoint` and `/keys`: same headers, different response formats**

`/checkpoint` and `/keys` are two GET endpoints of the Access Transparency transparency log (beta) in the Compliance API. Both expect a Compliance Access Key in `x-api-key` and a version such as `2026-10-21` in `anthropic-version`. The first replies in `text/plain` with a C2SP signed note, the log's latest signed checkpoint. The second replies in JSON with the verifier key set.

```bash
curl --fail-with-body -sS \
  "https://api.anthropic.com/v1/compliance/transparency_log/checkpoint" \
  -H "x-api-key: $ANTHROPIC_COMPLIANCE_ACCESS_KEY" \
  -H "anthropic-version: 2026-10-21"

curl --fail-with-body -sS \
  "https://api.anthropic.com/v1/compliance/transparency_log/keys" \
  -H "x-api-key: $ANTHROPIC_COMPLIANCE_ACCESS_KEY" \
  -H "anthropic-version: 2026-10-21"
```